**Letting a runner reach the Anthropic API directly again**

A Claude Code runner on a Linux VM normally sends Anthropic API calls through the self-hosted Agent Proxy (public beta). Reopening a direct path takes a hosts entry for `api.anthropic.com` plus the Anthropic API's IPv4 inbound range in the egress rule. Running `sudo nft add element inet claude_runner direct_api '{ <api-range> }'` opens it, but the next reload or reboot closes it. Runners that register directly therefore need the range written into the rule file's `direct_api` set:

```text
set direct_api {
  type ipv4_addr
  flags interval
  elements = { <api-range> }
}
```